**Questions from a developer whose `ant` CLI sign-in is being ignored**

*I ran `ant auth login`, but my code still uses an old API key. Why?*

Check whether the `ANTHROPIC_API_KEY` environment variable is set. When it is, both the Claude SDK and the `ant` CLI take that key and skip the search for a CLI sign-in. They also skip Workload Identity Federation, the method that gives short-lived tokens to code in CI, on a server, or in a cluster.

*Does anything outrank that variable?*

Yes. A credential that your code passes to the SDK comes before `ANTHROPIC_API_KEY`.

*How do I stop using the key?*

Unset the variable in every place the code runs, and then confirm which credential the CLI has picked up:

```bash
unset ANTHROPIC_API_KEY
ant auth status
```

The `unset` command covers the current shell only, so other places that set the variable need the same cleanup.

*Where does the Claude Console list keys like this one?*

Keys for calling Claude are Developer API keys. The Console labels each one simply "API key" and shows them on its **API keys** page. Personal keys and service account keys are both types of Developer API key.

*I also have an Admin API key. Could I send messages with that?*

No. An Admin API key works with the APIs that manage and report on an organization, and it can't call Claude. Of the two kinds of key, the Developer API key is the one that works with Messages.